# Runbook: a deployment's creator leaves the team

**Scope.** This runbook covers scheduled deployments (Claude Managed Agents, beta) on Claude Models on Google Cloud (Anthropic managed). A scheduled deployment launches agent sessions on a recurring cron schedule. The code uses the Python SDK.

**Why it is needed.** On this platform, a deployment goes on running even after its creator's Google Cloud access has been revoked. If the schedule should stop, someone has to pause or archive the deployment.

**Step 1: Pause while the team decides.**

```python
client.beta.deployments.pause(deployment.id)
```

From this call onward, scheduled triggers are suppressed. Two things are unaffected: sessions that earlier runs already started keep going, and the `run` endpoint still accepts manual runs. The deployment's `paused_reason` now reads `{"type": "manual"}`, and that value is cleared if the deployment is later unpaused.

**Step 2: Archive only what nobody needs.**

```python
client.beta.deployments.archive(deployment.id)
```

A pause can be undone, but an archive is final. The schedule ends, and the deployment accepts no further modifications. Confirm with the remaining owners before making this call, and leave the deployment paused if there is any chance that it will be wanted again.

**Step 3: Confirm through webhooks.** Pausing, unpausing and archiving each emit a webhook event from the Deployment events group. An application subscribed to those events learns of the change as it happens and has no need to poll the deployment's state, so a team can use the events to record which of the departing colleague's schedules were stopped.